A checkout helper for a clothing shop should show shoppers only the final price, while staff see the reasoning. The developer uses Claude Haiku 4.5 and has been splitting reply text with a regular expression.

Extended thinking, the deprecated Messages API setting that gives earlier models a token budget for reasoning, returns the two parts as separate content blocks. In the Python SDK:

```python
client = anthropic.Anthropic()
prompt = "A $120 jacket is 25% off. Sales tax is 8%. What do I pay?"

response = client.messages.create(
    model="claude-haiku-4-5",
    max_tokens=16000,
    thinking={"type": "enabled", "budget_tokens": 10000},
    messages=[{"role": "user", "content": prompt}],
)

for block in response.content:
    match block.type:
        case "thinking":
            print(f"Thinking: {block.thinking}\n")
        case "text":
            print(f"Answer: {block.text}")
```

Each block's `type` identifies it. A `"thinking"` block holds its content in `block.thinking`, which goes to staff, and a `"text"` block holds the shopper's answer in `block.text`.